`cma-values.yaml` configures the sandboxes chart of self-hosted Claude Managed Agents. On GKE it holds `platform: gke`, `image.registry` and the `egress` settings. It also needs the `release` line copied from `cma-server-values.yaml`, since the chart refuses `helm upgrade` when that line is missing. The `publicInternet` mode shown here lets sandbox code send any data it can read to the public internet.

```yaml
platform: gke
release: 1.2.3
image:
  registry: us-docker.pkg.dev/my-project/cma
egress:
  mode: publicInternet
  clusterCIDRs:
    - 203.0.113.10/32
  cmaServer:
    pods:
      namespace: cma-server
      matchLabels:
        anthropic.com/role: server
    port: 8400
```

```bash
helm install cma kubernetes/chart --namespace cma -f cma-values.yaml --wait
```